**Questions about pasting a regulation into reg-feed-watcher**

*Can `reg-feed-watcher` be used without running a feed check?*
Yes. The skill, found in the regulatory-legal plugin of anthropics/claude-for-legal, lists manual pasting of a regulatory development for classification and diff among its uses. The others are a run from the scheduled agent and a user saying "check the feeds", "what's new" or "regulatory update".

*What happens to the pasted text?*
This path is Tier 3, manual entry. The skill tells Claude to treat the regulatory text or summary as a single item, make no feed pull, go directly to Step 2 for classification and record the origin as "manual entry". Classification assigns a materiality tier based on the user's threshold, and the skill regards that filter as its value, since unfiltered feeds are noise.

*Is a paid subscription needed?*
No. Manual entry works regardless of subscription status.

*How is a pasted item labeled?*
It is tagged `[user provided]`. The skill requires a tag of origin on every citation and regulatory item. Retrieved material is marked `[Federal Register]`, `[<regulator> RSS]`, `[CourtListener]` or with the specific MCP tool name. Web results get `[web search — verify]`, and anything drawn from the model's training data gets `[model knowledge — verify]`.

*Which tags deserve attention first?*
Those containing `verify`, because the skill says these items carry higher fabrication risk than tool-retrieved ones. It also directs that tags never be stripped or collapsed, calling them the user's fastest signal about which citations to verify.